**Pre-release checklist for a Python service that sends Claude a task budget**

Before shipping, confirm each item. A task budget is an advisory token allowance for Claude's whole agentic loop, and the feature is in beta.

1. **Platform.** The beta is offered on the Claude API, Claude Platform on AWS, Claude Models on Google Cloud (Anthropic managed and Google managed), and Microsoft Foundry.
2. **Model ID.** It must be one of `claude-fable-5-2`, `claude-mythos-5-2`, `claude-fable-5-1`, `claude-mythos-5-1`, `claude-fable-5`, `claude-mythos-5`, `claude-mythos-preview`, `claude-opus-5-6`, `claude-opus-5-5`, `claude-opus-5`, `claude-sonnet-5-6`, `claude-sonnet-5-5`, `claude-haiku-5-5`, `claude-opus-4-8` or `claude-opus-4-7`.
3. **Beta header.** The request includes `task-budgets-2026-03-13`, which the Python SDK call below passes in `betas`.
4. **Placement.** `task_budget` is nested in `output_config`.
5. **`type`.** The value is always `"tokens"`.
6. **`total`.** The figure covers everything Claude can spend across the loop. Thinking, tool calls and tool results count alongside output, so size it for all four.
7. **`remaining`.** This field is optional and holds the remainder carried over from a prior request. Left out, it defaults to `total`.

A Claude API request in the Python SDK that passes every check:

```python
import anthropic

client = anthropic.Anthropic()

with client.beta.messages.stream(
    model="claude-opus-5-6",
    max_tokens=128000,
    output_config={
        "effort": "high",
        "task_budget": {"type": "tokens", "total": 64000},
    },
    messages=[
        {"role": "user", "content": "Outline a test plan for the billing module."}
    ],
    betas=["task-budgets-2026-03-13"],
) as stream:
    response = stream.get_final_message()

print(response.usage)
```

Because this call omits `remaining`, that value defaults to the `total` of 64,000 tokens.